More than 3,000 interviews a day, an 85% cut in recruitment costs, and human interview pass rates that were 5x higher: these are the figures Anthropic published for micro1, a recruiting company whose AI interviewer is built on Claude. The cost reduction was measured against traditional recruiting methods, and the daily interview count refers to interviews conducted by AI.